# The work queue as a control plane

A self-hosted environment in Claude Managed Agents (beta) splits responsibility. Anthropic's orchestration layer keeps the agent loop, while a customer-run worker long-polls a work queue and executes tools. Operators interact with that queue through two operations: `stats`, which describes an environment's queue, and `stop`, which ends one work item. Both are offered in the SDK under `client.beta.environments.work.*`, in the `ant` CLI as `ant beta:environments:work stats` and `ant beta:environments:work stop`, and over REST:

```text
GET  /v1/environments/{id}/work/stats
POST /v1/environments/{id}/work/{work_id}/stop
```

REST requests include the `managed-agents-2026-04-01` beta header. Authentication is by `x-api-key`; the environment key, which the worker uses, is the wrong credential for these calls. Because the API key covers the whole organization, the requests should come from outside the worker host, where agent tool calls would be exposed to `ANTHROPIC_API_KEY`.

A `stats` response is a small object, `{type:"work_queue_stats", depth, pending, oldest_queued_at, workers_polling}`. In Python, run from an operator's machine:

```python
import os
import anthropic

client = anthropic.Anthropic()
print(client.beta.environments.work.stats(os.environ["ANTHROPIC_ENVIRONMENT_ID"]))
```

Queue statistics describe the queue, and individual tool calls are observed another way. The API emits no OpenTelemetry tool spans for tools that a self-hosted sandbox runs. Those spans come from the SDK environment worker in Python, TypeScript or Go, generated within the worker's own process. An operator therefore watches the queue from a separate machine and collects tool traces from the worker.